**Fable or Mythos: which one is cheaper when I want Claude's high-speed output?**

Neither. Claude Fable 5.2 and Claude Mythos 5.2 carry an identical price in fast mode, the setting (`speed: "fast"`) that delivers up to 2.5x higher output tokens per second. Each charges $16 USD / MTok for input and $80 USD / MTok for output, where MTok means one million tokens.

A workload of 500,000 input tokens and 100,000 output tokens comes to $8 plus $8, or $16, on either model. Prompt caching multipliers and the data residency multiplier apply on top of those rates.

One platform is different: on Claude Models on Google Cloud (Google managed), the fast mode price is set by Google Cloud, so look up its rates for these two models instead.